**A teammate left me an MCP tunnel stack on Docker Compose. His notes say to `cat` a token file, but another runbook of ours says to grab the token from the Console. Who's right?**

Both can be, since each describes a different install path for MCP tunnels on Claude Platform (research preview). In the programmatic-access flow, which has a `setup` service that authenticates through Workload Identity Federation, the token is read from a file:

```bash
export TUNNEL_TOKEN=$(sudo cat data/tunnel-token)
```

The manual flow has no `setup` service. There, `TUNNEL_TOKEN` is the token copied from the tunnel detail page in the Claude Console:

```bash
export TUNNEL_TOKEN='eyJ...'
```

Check whether `docker-compose.yaml` defines a `setup` service to tell which flow your teammate used.